Claude in Chrome accepts two styles of request for organizing Google Drive. The user can describe the kind of organization they want, or they can let Claude work out a folder structure from the files it finds. In either case, the prompt should mention any specific folders that need to be preserved and any naming convention that the user prefers.